Sharing a host with another credential in the same Claude Tag Bundle is sometimes allowed and sometimes not. Against a credential that the API can edit, only an exact duplicate of hosts and path prefixes conflicts, and list order makes no difference. Against a read-only credential, one that the API can read but not change, a single shared host conflicts even when the paths differ. The beta Claude Tag API for Claude Enterprise organizations answers either conflict, on add or update, with `409`.